Removal from a Claude Enterprise organization can reach high-permission accounts when SCIM group mappings are switched on. Under group mappings, SCIM provisions users who belong to an Identity Provider group mapped to a role, and elevated permissions do not substitute for that group membership. The single Primary Owner is the one exception. The accounts that still need a role-mapped group in order to stay are those with the Owner or Admin role.